The shape `{role, content, thinking?, name?, attachments?}` describes one turn in an eval trace produced under the `/claude-api build-eval` workflow for Claude API apps. A trace is a JSON list of these turns covering one case's entire conversation, saved as `traces/<id>_rep<k>.json`. The question marks flag optional fields. Only five strings are valid for `role`: `system`, `user`, `assistant`, `tool_call` and `tool_result`.

```json
[
  {"role": "system", "content": "You are a helpful trading assistant."},
  {"role": "user", "content": "What's AAPL trading at?"},
  {"role": "assistant", "content": "AAPL is trading at $187.42."}
]
```